To avoid repeating a string, the developer of a home-renovation budgeting chat defined one constant for the server-side summarizing option and used it in two request fields. A reviewer flags it.

The reviewer is right, because compaction in the Claude TypeScript SDK takes two identifiers with different spellings. The beta flag uses hyphens, and the edit type uses an underscore with an unbroken date:

```typescript
const response = await client.beta.messages.create({
  betas: ["compact-2026-01-12"],
  model: "claude-opus-5-6",
  max_tokens: 16000,
  messages,
  context_management: {
    edits: [{ type: "compact_20260112" }],
  },
});
```

`compact-2026-01-12` belongs in `betas`, while `compact_20260112` belongs in `context_management.edits`. Compaction is a beta feature on Fable / Mythos 5/5.1/5.2, Opus 4.6+ and Sonnet 4.6+. It summarizes earlier context once input reaches the trigger (150K tokens by default) and returns a `compaction` block, which the chat keeps by appending `response.content` to `messages`.